**Why one request to Claude can fit very different stories**

A 200-word tale with a single character and a 2,000-word story with a cast of five can both be valid answers to the same request, if that request says nothing about length or cast. The type of talent being discovered can be just as open. Building with the Claude API, a Claude Academy course, illustrates this with a vague prompt: "write a short story about a character who discovers a hidden talent." Adding specific guidelines narrows those choices for Claude.